Before running a comparison across Opus versions, a developer at a weather-dashboard company needs to know which ones qualify. Her test agent launches a forecast backfill that takes minutes and should field follow-up questions during the run.

That calls for async tools in Claude Managed Agents, a beta feature that lets the agent keep working and respond while tool calls are running. Four Opus models support it:

* Claude Opus 5.6 (`claude-opus-5-6`)
* Claude Opus 5.5 (`claude-opus-5-5`)
* Claude Opus 5 (`claude-opus-5`)
* Claude Opus 4.8 (`claude-opus-4-8`)

Each is listed for the Claude API, Claude Models on Google Cloud (Anthropic managed), and Claude Platform on AWS, so the four-way comparison can run on any of them. Async tools are turned on per session, so every test session is created with `async_tools` set to `{"type": "enabled"}`, and requests carry the beta header `managed-agents-2026-04-01`.